Cloudflare MCP is the Model Context Protocol server that the claude-automation-recommender skill, part of the Claude Code Setup plugin, recommends for projects on Cloudflare. The skill ties the recommendation to four Cloudflare products: Workers, used for edge functions; Pages, used for static site hosting; R2, which provides object storage; and D1, an edge SQL database.